The `[Text from file sha256:<hash>:<path>]` entry, which holds text that Claude sent to a connector through a file, is not guaranteed in a Claude Enterprise Compliance API remote session transcript. It can be missing, for example, when the call was denied, when the user stopped Claude while it was running, when the text was edited before sending, or when the session ran on a self-hosted runner pool. File uploads and attachments use the same kind of reference and receive no entry.